Four support archetypes fill the ticket queue in the customer-support breakout, an exercise in Anthropic's agent-sdk-workshop repository. The quick self-serve question, expected to take 30 seconds, is ticket T-1049. The resolvable known issue that already has a documented workaround is T-1047. An Enterprise single sign-on (SSO) problem, likely a common misconfiguration but involving a churn-risk customer, is filed as T-1048. The angry billing complaint about an apparent duplicate charge, which may not be a duplicate at all, is T-1050.